**License of `@anthropic-ai/foundry-sdk` below 1.0.0?**

*I assumed every Claude TypeScript package flipped to Apache the moment `@anthropic-ai/sdk` 1.0.0 came out. Our lockfile still has a 0.x Foundry package. Which license is it under?*

That copy is still under the MIT License. Each TypeScript platform package moves to the Apache License, Version 2.0 in its own 1.0.0 release. This holds for all five:

- `@anthropic-ai/bedrock-sdk`
- `@anthropic-ai/vertex-sdk`
- `@anthropic-ai/foundry-sdk`
- `@anthropic-ai/aws-sdk`
- `@anthropic-ai/google-cloud-sdk`

When you adopt API version `2026-10-21`, raise the platform package to v1 together with `@anthropic-ai/sdk` 1.0.0. Its earlier versions need a core SDK below 1, so leaving it behind makes your package manager install a second, older copy of `@anthropic-ai/sdk`.